A Cowork reminder in a task on your computer depends on Claude Desktop being open. Reminders are requests for Claude to continue a conversation at a later time, offered where an organization deploys Claude Desktop with its own model provider. If the due time passes while the app is closed, the reminder isn't delivered then. It comes after you open Claude Desktop again, so it arrives later than the time you asked for.